`ReadAsStream()` and `ReadAsString()` are the two readers on the `HttpResponse` that `client.Files.Download` returns in the Anthropic C# SDK (12.41.0 or later, no beta header). `ReadAsStream()` hands back a `Stream`, which suits copying a Claude Files API file to disk. `ReadAsString()` reads the same content as a string. The stream form looks like this:

```csharp
using var download = await client.Files.Download("file_011CNha8iCJcU1wXNR6q4V8w");
await using Stream body = await download.ReadAsStream();
```